**Q: Our Claude computer use sessions run long, and cost and latency keep creeping up. Where should we focus first, and what's the overall approach?**

Look at context management. Anthropic reports in its May 2026 article "Best practices for computer and browser use with Claude" that it has more impact on long-running-agent cost and latency than almost any other optimization. It has two goals: keeping total tokens bounded, and keeping prompt caching effective so you don't repeatedly pay full price for the same prefix. Anthropic describes three layers that compose cleanly. First, place cache breakpoints on content that will recur across turns. Second, prune old screenshots without breaking the cache. Third, summarize the history when pruning isn't enough.